**Streaming one thread's events from a beta session in Go**

A thread's event stream lives at GET /v1/sessions/{session_id}/threads/{thread_id}/stream. That differs from the session-level stream, whose path is /v1/sessions/{session_id}/events/stream, because the thread path has no /events segment. On the Go side the result is an `*ssestream.Stream` of `anthropic.BetaManagedAgentsStreamSessionThreadEventsUnion`, returned alone without a second error value. The Anthropic Go SDK offers this as the beta method `client.Beta.Sessions.Threads.Events.StreamEvents`.

```go
client.Beta.Sessions.Threads.Events.StreamEvents(ctx context.Context, threadID string, params anthropic.BetaSessionThreadEventStreamParams) *ssestream.Stream[anthropic.BetaManagedAgentsStreamSessionThreadEventsUnion]
```